**Can Claude manage whole Postman collections through the connector, or just read them?**

It can do both. The Postman connector for Claude lists five tools that deal with collections, and three of them change things: createCollection, updateCollection and deleteCollection. The other two are for retrieval, namely getCollection and getAllCollections. So on the Claude marketplace listing, collection support in the Postman connector covers creating, updating, deleting and getting, and it includes a separate tool named for fetching all collections alongside the tool named for fetching a single one.